**Three different input token counts in `response.usage`. What does each one mean for my bill?**

With prompt caching on the Claude API, input tokens fall into three groups, each priced differently. `cache_creation_input_tokens` counts tokens written to the cache, at about 1.25x cost. `cache_read_input_tokens` counts cache hits, meaning tokens served from the cache, and these are billed at a reduced rate that differs by model. `input_tokens` counts the uncached tokens, which cost full price. In the Python SDK:

```python
print(response.usage.cache_creation_input_tokens)  # written to cache
print(response.usage.cache_read_input_tokens)      # served from cache
print(response.usage.input_tokens)                 # uncached
```